**Deploy first, then implement: a case from the re:Invent 2025 coding agent demo**

An autonomous coding agent that depends on a deployment pipeline has to know when that pipeline has finished. The archived Anthropic repository `riv2025-long-horizon-coding-agent-demo`, built for AWS re:Invent 2025, documents this in its `CLAUDE.md`, whose configuration as of 2026-02-26 names the model `us.anthropic.claude-opus-4-6-v1`.

During the runs for issues #17 and #22, the agent produced infrastructure code in CDK (the AWS Cloud Development Kit) and backend Lambda handlers simultaneously. It did not pause for CI/CD deployment, and `VITE_API_URL`, the variable that gives the frontend its API address, was never connected. Three problems were listed. Because the variable was unset, the frontend defaulted to localStorage. The agent never polled deploy-state, the deployment status held in SSM (AWS Systems Manager); CloudWatch contained zero log entries for "deploy", "ssm" or "apiUrl". Finally, the deploy-infrastructure workflow failed 3 times because build steps were missing, a fault fixed in commit `4a8867c`.

Commit `3744400` enforced a CDK-first deployment flow by updating the prompts in three files: `prompts/system_prompt.txt`, `prompts/canopy/system_prompt.txt` and `claude_code.py`. The same commit added `--region us-east-1` to all SSM commands, which had lacked it.

The old "Phase 2: Infrastructure + Backend" became two phases. In Phase 2a the agent writes CDK code plus stub handlers, then commits and pushes. Phase 2b has it poll SSM deploy-state until it shows succeeded, and only then implement the full handlers. Phase 3 explicitly wires `VITE_API_URL`: the agent reads the API URL from SSM deploy-state and creates `frontend/.env`.